When all runners in a fixed Claude Code self-hosted fleet are online and sessions still sit in the queue, one possible cause is sessions that have finished their turn but haven't given anything back. With default settings, such a session retains its slot and keeps the runner locked to its owner, so sessions from other owners can't take the runner's unused slots. Teams whose cloud scheduled task opens a fresh session on every run may see all slots occupied by these idle sessions. This applies to self-hosted environments, in public beta for Team and Enterprise plans.